**Moving a lead agent onto a newer subagent version**

To have a lead agent in Claude Managed Agents (beta) start using the newer version of an agent it delegates to, the change goes on the lead agent itself. Updating the lead without including its list of subagents leaves the existing pins as they were. The update has to send `subagents.predefined_agents` referencing the new version. An entry can state `version` directly, and an entry with no `version` is pinned to the latest one when an update sends the list. This applies to the `multiagent_20261001` type; Amazon Bedrock accepts only the `coordinator` type.